"Three-arm protocol" names an A/B/C experiment for teams migrating to preserved thinking on the Claude API, the check under which models including Claude Fable 5.1, Opus 5.5+ and Sonnet 5.5+ tie each `thinking` block to the conversation that produced it. It applies when the project has an eval of its own. The arms are the current harness (the code that builds requests), that harness with `drop_block` set, and the repaired harness with `drop_block` set. All three are scored on a single frozen set of inputs.